**Uploading files when the browser executor cannot read the caller's filesystem**

In some deployments of the Claude Messages API's browser toolset, the browser executor has no way to read the caller's filesystem. For those cases, files that the harness has staged are referenced in `document_ids`. Files that sit on the browser executor's own filesystem are listed by path in `paths` instead. An empty array is invalid for either field, because each has `minItems: 1`. With placeholder values:

```json
{ "target": { "type": "ref", "ref": "ref_7" }, "document_ids": ["..."] }
```

Both fields belong to `BrowserFileUploadInput`, which the `file_upload` tool takes.